At a mid-sized company, a network administrator maintains the piece of infrastructure that sits between the developers' tools and the model provider. All model traffic goes through it. She is asked whether this setup will still work with Claude's auto mode next year.

That middle layer is an LLM gateway or proxy, and Anthropic's December 18, 2026 notice addresses it directly. Starting February 16, 2027, auto mode will require server-side safety checks, while client-side checks will stop working. To keep auto mode available, the gateway has to meet two conditions. It must pass requests and responses through unchanged, and it must route them to a Claude model.

Her task before the deadline is to confirm both conditions. Anthropic points gateway operators to its gateway guide.